Going back as far as 0.17, or further, means running self-hosted Claude Managed Agents without the ability to get per-agent OAuth access tokens through signed grants. These releases lack that beta feature, and they don't simply ignore its configuration: as long as it is present, the server can't start. The feature is workload authorization grants (WAG), and the setting to unset before starting the older release is `agent_identity.wag`.